**Where do I actually click to accept the Platform Zero Data Retention terms? We're on the Claude API directly, though a sister team uses Bedrock.**

For an organization on the Claude API, sign in to the Verification Portal at https://portal.anthropic.com/programs/platform-terms and select the organization. The terms sit under **Programs**, and the person accepting must be an admin of the organization that creates your user profiles. Amazon Bedrock works differently: if you use Bedrock, start in AWS instead. Before anyone accepts, read about separating eligible traffic, since early acceptance can give zero data retention (ZDR) to end customers who aren't eligible.